A successful start doesn't show that the self-hosted Agent Proxy in Claude Code found its request hook, the `request` executable that blocks or answers requests, because the proxy also starts when the hook is absent. Confirm it in the log after the restart. Look at the lines from that start up to and including `agent_proxy_listening`; none of them should be `agent_proxy_hook_missing`.